Two liver findings stop the study drug permanently: bilirubin above 10× the upper limit of normal (ULN), which is Grade 4, and drug-induced hepatitis, defined as ALT/AST >3× ULN AND bilirubin >2× ULN. Other findings lead to a hold. Grade 3 bilirubin (>3-10× ULN) waits for ≤1.5× ULN and restarts one level lower. ALT/AST waits for ≤2.5× ULN or baseline, with a one-level reduction always at Grade 4 (>20× ULN) and at Grade 3 (>5-20× ULN) only past 14 days of recovery. This is the template hepatic table of the clinical-trial-protocol skill in anthropics/healthcare, which drafts preliminary protocols.